**I'm trying to call `anthropic.NewBetaAssistantMessage` to add Claude's reply to my history, and it won't compile. Am I missing an import?**

Your imports aren't the problem: the Anthropic Go SDK has no `NewBetaAssistantMessage` function. To carry a response from the beta Messages endpoint back into the conversation, for example when you use the compaction beta, convert the response itself with `.ToParam()` and append the result:

```go
resp, err := client.Beta.Messages.New(ctx, params)
if err != nil {
    log.Fatal(err)
}

params.Messages = append(params.Messages, resp.ToParam())
```

In this code, `params` is an `anthropic.BetaMessageNewParams`, and its `Messages` field is a `[]anthropic.BetaMessageParam`. After the append, the reply is part of the history that your next request sends.